# Design note: layered policies in Claude Approvals

**Background.** Claude Approvals attaches a check to the GitHub pull requests that it evaluates, stating who has to approve according to a policy file. Rules can come from an organization policy, from a repository's root policy file, and from policy files in subdirectories. This note covers how a rule stays in force across those layers, and what sits outside the policy.

**Organization and repository.** Adding a rule in a repository can replace the organization's rules, and a stricter organization rule has no special protection. The organization keeps a rule active by setting `nested: inherit` on it in the organization policy. Order matters: set it before the repository adds its own rule. Scope matters too, since `inherit` takes effect in every repository that the organization rule matches.

**Root and subdirectories.** The same key on a root rule makes it also apply under policy files in subdirectories:

```yaml
    paths: ["**"]
    nested: inherit
```

This isn't absolute. A parent policy file can bypass the rule with `nested: bypass`.

**The GitHub layer.** No policy blocks a merge by itself. The **Claude Approvals** check blocks only where GitHub lists it as a required check, and branch rules determine what merges. While the check is optional, or while the policy runs in observe mode instead of being enforced, pull requests can merge without human review. Even a required check with an enforced policy can allow that through settings such as `seats: 1`, which the author can fill.

**Recommendation.** Before enforcing, the repository's administrators or security reviewers should check how the policy layers and the GitHub settings work together.